A moving company estimates truck sizes from customers' item lists with a Python service on ECS. Its developer wants the task's IAM role to serve as the Claude API login. Workload Identity Federation (WIF) does this by exchanging an AWS-signed token. In the Anthropic Python SDK, `WorkloadIdentityCredentials` is passed as `credentials`, along with a function that fetches the token string from AWS Security Token Service (STS):

```python
import os

import anthropic
import boto3
from anthropic import WorkloadIdentityCredentials


def get_sts_web_identity_token() -> str:
    sts = boto3.client("sts", region_name="us-east-1")
    resp = sts.get_web_identity_token(
        Audience=["https://api.anthropic.com"],
        SigningAlgorithm="RS256",
        DurationSeconds=300,
    )
    return resp["WebIdentityToken"]


client = anthropic.Anthropic(
    credentials=WorkloadIdentityCredentials(
        identity_token_provider=get_sts_web_identity_token,
        federation_rule_id=os.environ["ANTHROPIC_FEDERATION_RULE_ID"],
        organization_id=os.environ["ANTHROPIC_ORGANIZATION_ID"],
        service_account_id=os.environ["ANTHROPIC_SERVICE_ACCOUNT_ID"],
        workspace_id=os.environ.get("ANTHROPIC_WORKSPACE_ID"),
    ),
)
```

The function is handed over uncalled, and the SDK calls STS again on each refresh. Three IDs are read with `os.environ[...]`; only the workspace ID uses `os.environ.get(...)`.